Judging a contact's fit or positioning a pitch requires knowing what the user's own company sells and who buys it (its ICP), while a plain lookup of a person needs none of that. For steps that do need it, the order of sources is fixed: `Me.company` for name, domains and a summary; if that comes back empty, an Organization lookup of the company; then a web search; and finally a question to the user, asked once per session. The Common Room plugin's contact-research skill gives Claude these rules under the term "company context".